**Q: On the Anthropic API, which model do I give Claude Code if I want no thinking at all? I assumed `/model sonnet` would do.**

The `sonnet` alias won't work for that. An alias is a short name that resolves to a particular model version, and aliases such as `sonnet` select models where extended thinking can't be turned off. On the Anthropic API, `sonnet` resolves to Sonnet 5.6.

Choose the model by its ID instead. Claude Code can turn thinking off on the Anthropic API for models such as `claude-opus-5`, `claude-sonnet-5`, and `claude-haiku-4-5`:

```bash
claude --model claude-sonnet-5
```

Then disable thinking with the session toggle (`Option+T` on macOS, `Alt+T` on Windows and Linux), with the thinking row in `/config`, or by setting `MAX_THINKING_TOKENS=0`.